**Will a smoke test that charges our own organization survive launch?** *CI bills a profile linked to the org that owns our OAuth app. Anthropic only lets us bill customers.*

It passes only as long as the app's status is **Testing**. For an organization limited to billing customers, meaning every model request must bill a linked user profile, the Linked billing beta permits billing a profile linked to the app's owning organization during **Testing** and at no other time. With any other status, the Claude API answers those requests with `linked_billing_required`. The limit's access-type rule matters too: such an organization can bill only user profiles whose `access_type` is `passthrough`.